Reading any data file from within Claude Code, attaching a DuckDB database and querying it, searching the DuckDB/DuckLake docs, searching the logs of past sessions, and installing or updating DuckDB extensions are all tasks covered by one plugin in the Claude plugin marketplace. That list of capabilities is the one given in the plugin's own marketplace listing on claude.com. The plugin in question is DuckDB Skills, made by the DuckDB Foundation.